Sticky notes full of half-remembered commands cover the monitor of a developer who builds a greeting-card text generator. He can't recall whether the verb or the noun comes first, and he keeps guessing at flag names.

All commands in the `ant` CLI, the Claude API's command-line tool, share one pattern: the resource comes first, the action second, and flags last. A colon joins a nested resource to its parent.

```text
ant <resource>[:<subresource>] <action> [flags]
```

```bash
ant models list
ant messages create --model claude-opus-5-6 --max-tokens 1024 ...
```

In these examples `models` and `messages` are resources, while `list` and `create` are actions. The built-in help replaces the sticky notes: `ant --help` prints the full list of resources, and appending `--help` to any subcommand, as in `ant messages create --help`, shows the flags that it takes.